**I heard the Messages API is only for Anthropic's newest models, and that it has no zero data retention option. True?**

Both claims are wrong. The Claude Messages API, served at `/v1/messages`, is available on every model, so it covers Claude Haiku 4.5 (`claude-haiku-4-5-20251001`) as well as `claude-opus-5-6`. Retirement is a separate matter: all requests to a retired model fail.

On data handling, the Messages API is eligible for zero data retention (ZDR) and for HIPAA readiness. The ZDR eligibility concerns standard API calls for generating Claude responses, and it has one qualification: restrictions apply to Covered Models. Check whether the model that you call is a Covered Model before you assume that ZDR applies without limits.